**Q: Polyglot shop: Python, TypeScript, Java, C#, PHP, Go, Ruby. Which SDK versions are too old for user profiles on Claude Models on Google Cloud (Anthropic managed)?**

Each language has a cutoff, and versions below it fail in one of three ways:

| SDK | Too old | What goes wrong |
|---|---|---|
| Python | before 2.3.0 | calls go to the workspace URL |
| TypeScript `@anthropic-ai/google-cloud-sdk` | before 1.1.1 | calls go to the workspace URL |
| Java | before 3.3.0 | calls go to the workspace URL |
| C# `Anthropic.GoogleCloud` | before 1.0.1 | calls go to the workspace URL |
| PHP | before 1.3.0 | calls go to the workspace URL |
| Go | before 2.3.0 | has only `client.Beta.UserProfiles` |
| Ruby | before 2.3.0 | raises `NotImplementedError` |

Move each service to the latest client, or call the organization-level base URL.